`get_admet` is the tool in the ChEMBL connector for Claude that provides calculated molecular properties used to assess drug-likeness. The properties include lipophilicity, reported as ALogP, polar surface area, hydrogen bond donors and acceptors, Rule of Five violations, and QED drug-likeness scores. It is one of six primary tool calls through which the connector reaches EMBL-EBI's ChEMBL drug discovery database.